`ruleId: <id>`, placed at the top level of a rule entry, is how TRES Finance supports editing an existing rollup rule that is still PENDING. Rollup rules aggregate repetitive sub-transactions into one entry per interval. The edit carries a risk: pending rules may be auto-approved after a delay, so an in-place change can race with activation. For that reason the tres-rollup-rules skill of the TRES Finance plugin for Claude Code tells Claude to prefer creating new rules and to edit a pending rule only when the user explicitly asks.